**Reviewing a migration PR that only touches the request. Anything missing?**

*A teammate replaced our thinking-off setting with `thinking: {"type": "adaptive"}` for Claude Sonnet 5.6. The code that reads responses is unchanged.*

The response side is what's missing. With adaptive thinking, a Claude Sonnet 5.6 response can begin with `thinking` blocks, which hold the model's reasoning rather than its answer. Code that ran with thinking off can break on them, and the API raises no error to warn you, since the request itself is valid.

Ask your teammate to find every spot that treats the start of a response as the answer text, and to update it to handle `thinking` blocks. Have them review `max_tokens` in the same PR, because thinking counts toward that limit on Claude Sonnet 5.6.